**Worked example: two tenants and one session on the Agent SDK hosting cookbook's Kubernetes gateway**

This example shows session ownership in Tier 3 of the Claude Agent SDK hosting cookbook (anthropics/claude-cookbooks), where a gateway routes each session to its own pod.

The setup starts in `hosting/kubernetes` with `ANTHROPIC_API_KEY` exported. Running `./kind-quickstart.sh` builds three images, loads them into a local kind cluster (Kubernetes in Docker), applies every manifest and port-forwards the gateway to `localhost:8080`. It also generates bearer tokens for the demo tenants `alice` and `bob` and prints them at the end.

```bash
export ALICE_TOKEN=...   # printed by kind-quickstart.sh
export BOB_TOKEN=...
```

Alice opens a session named `demo`:

```bash
curl -N -X POST http://localhost:8080/sessions/demo/messages \
  -H "Authorization: Bearer $ALICE_TOKEN" \
  -H 'Content-Type: application/json' \
  -d '{"prompt": "What tools do you have?"}'
```

The session now belongs to `alice`. The gateway stores the creating tenant in Redis and checks it on each subsequent request.

Bob repeats the call with his own token:

```bash
curl -N -X POST http://localhost:8080/sessions/demo/messages \
  -H "Authorization: Bearer $BOB_TOKEN" \
  -H 'Content-Type: application/json' \
  -d '{"prompt": "What tools do you have?"}'
```

The response is `403 {"detail":"session belongs to another tenant"}`. If the `Authorization` header is left out so that no token is sent, the response is `401`.

The gateway tells the two callers apart by means of the tenant map, a static `token:tenant,token:tenant` string kept in the `gateway-tenants` secret. The `authenticate()` function in `gateway/main.py` is a stub. Replacing it with an identity provider (IdP) lets the gateway derive the tenant from a real credential in place of the static map.